Inlining on an extra hillclimb results page, a static HTML page built beyond `report.html`, is reserved for the artifact a grade depends on, and a test-split (held-out) artifact is never inlined. Transcripts, tool results and large artifacts are linked, because inlined copies multiply by cases x reps x rounds, where reps are repeat runs of a case, and the page balloons. A side-by-side transcript view is added only when the user asks. These rules apply to an eval hillclimb, the round-by-round improvement of a Claude app.